**Do I need `client.beta` for enrollment links in Python?**

*I had it in my head that everything about user profiles lives under `beta` in the Anthropic Python SDK.*

Not for the standard call. Creating a Verification Portal enrollment link, which an end customer uses to link a user profile to their Anthropic organization, sits outside the beta namespace:

```python
client = anthropic.Anthropic()

action_url = client.user_profiles.action_urls.create(
    "uprof_011CZkZCu8hGbp5mYRQgUmz9",
    action={"type": "enroll_end_user"},
)

print(action_url.url)
```

The first argument is the user profile's ID, and `.url` on the returned object is the link.

Claude Platform on AWS is the case where `beta` applies. It uses a different call, `client.beta.user_profiles.create_enrollment_url()`, which maps to `POST /v1/user_profiles/{id}/enrollment_url`.